**Payload diffing or cache diagnostics: two ways to localize a Claude API cache miss**

The `usage` fields of a Claude API response show that a cached prefix broke, but not where. Two techniques supply the location.

| | Payload diffing | Cache diagnostics |
|---|---|---|
| Comparison runs | On your side | On the server |
| Setup | Log full JSON request bodies | Send a `diagnostics` object on every request |
| Payload logging | Required | Not needed |
| Result | The first point of divergence | The category that diverged |
| Availability | Wherever bodies can be logged | Only on platforms that offer it |

**Payload diffing** works on neighbouring pairs from a run of consecutive requests. Differences at the end are normal because a turn was appended. Everything before that must be byte-identical to the earlier prompt, and the first place it isn't (ignoring `cache_control` markers) is the invalidation point. Because it inspects what was really sent, it reveals faults that survive code review, such as reordered keys from a library, nondeterministic serialization, or a value that varies only from one request to the next.

**Cache diagnostics** is opt-in and chains requests together. The opening request carries a null pointer:

```json
"diagnostics": {"previous_message_id": null}
```

Every later request carries the `id` of the response before it:

```json
"diagnostics": {"previous_message_id": "<id of the previous response>"}
```

From the second turn onward, `diagnostics.cache_miss_reason.type` reports which part differed: the model, the system prompt, the tools, or the message history.

Diagnostics suits a team that has no request logging and runs on a platform with the feature. Diffing suits a platform without it, or a case where the category is known and the offending bytes still have to be found.